Which model served the request is worth checking when structured outputs from the Claude API don't look right, because the causes aren't the same across all models. For instance, code that expects a status of `open` might receive the same word capitalized differently. Differences of this kind in enum capitalization are among the causes specific to Claude 5.5 and earlier models, which have their own structured outputs guidance.